Batch processing is supported by every Claude API server tool, meaning every tool that the API executes itself. The agentic loop in which the API runs tool calls works in a batch just as it does for synchronous requests, except that the per-turn iteration limit is higher. Reaching that limit ends the response with `stop_reason: "pause_turn"`, and a follow-up request containing the returned content continues the turn.